# Decision record: output formats for our analytics Skill

**Context.** Our Agent Skill, a `SKILL.md` file that instructs Claude, produces a weekly report whose layout must never vary and exploratory analyses whose shape depends on the findings. Three common authoring patterns were available: templates, which supply the output format; examples, which supply input/output pairs; and conditional workflows, which guide Claude through decision points.

**Decision 1: a strict template for the weekly report.** Strict wording suits firm requirements such as API responses or data formats.

````markdown
ALWAYS use this exact template structure:

```markdown
# [Analysis Title]

## Executive summary
[One-paragraph overview of key findings]

## Key findings
- Finding 1 with supporting data
- Finding 2 with supporting data
- Finding 3 with supporting data

## Recommendations
1. Specific actionable recommendation
2. Specific actionable recommendation
```
````

**Decision 2: a flexible template for exploratory work.** Adaptation is useful here, so the headings stay and the constraints loosen.

````markdown
Here is a sensible default format, but use your best judgment based on the analysis:

```markdown
# [Analysis Title]

## Executive summary
[Overview]

## Key findings
[Adapt sections based on what you discover]

## Recommendations
[Tailor to the specific context]
```

Adjust sections as needed for the specific analysis type.
````

**Decision 3: examples where style matters.** Each report also needs a short announcement note, and its quality depends on seeing what a good one looks like. We will include input/output pairs, as in regular prompting, since they convey style and level of detail more clearly than descriptions alone.

**Consequences.** The weekly report keeps a one-paragraph summary, findings backed by data and numbered recommendations. Exploratory reports may differ from one another in their sections.